# Troubleshooting: Agent Proxy heartbeats refused with 401 or 403

**Applies to:** the self-hosted Agent Proxy for Claude Code.

**Symptom:** the readiness endpoint `/readyz` answers 503, and the proxy's log shows heartbeats refused with status 401 or 403. Readiness depends on Anthropic accepting a heartbeat from the proxy.

**Diagnosis:** on the proxy's machine, as the proxy's account, run `doctor` by the full path of that account's `claude`. In Kubernetes, run it inside the proxy's container.

```
claude self-hosted-agent-proxy doctor
```

Find the `API:` line in the output. A passing line means the next step is your Anthropic account team. A failing line has a fix that depends on its message:

| The `API:` line reports | Fix |
|---|---|
| `refused the agent proxy key` or `this key doesn't match our records` | The Agent Proxy key is wrong, expired, revoked, or not recognized. Replace it, then restart the proxy. |
| `refused to trade the agent proxy key`, with a revoked key or token or an unrecognized key as the reason | Replace the key, then restart the proxy. |
| An address that the environment doesn't allow | Ask the organization admin who set the environment's address list to add the proxy's outbound address. |
| An IP address outside the organization's `allowed range` | Add the proxy's outbound address to the organization's IP allowlist. |
| Anything else | Check that the proxy's machine reaches the Anthropic API, wait, and rerun `doctor`. Contact your Anthropic account team if it fails again. |

**Reading note:** the message `refused to trade the agent proxy key` lists several possible causes before it gives the actual one. Use the reason that follows `deleted or different environment:` to choose a row.